When `POST` requests from Claude Tag to a host stop working in a channel whose environment already permitted that host, a bundle's rule for the same host can be the cause. Such a rule confines Claude to the methods and paths that it lists, and `POST` is not among its default methods. The rule in question is an allow domain entry, and its `methods` field inside `match` sets which HTTP methods pass. Claude Enterprise organizations can edit it with the beta Claude Tag API.